Turning stored research data into a readable document is the last job of Research Only mode. The intervention details come from `waypoints/intervention_metadata.json`, the research findings come from `waypoints/01_clinical_research_summary.json`, and Claude is directed to read both after Step 1 has finished successfully. The formatted markdown it produces goes to `waypoints/research_summary.md`. These instructions come from the clinical-trial-protocol-skill, which Anthropic keeps in the anthropics/life-sciences GitHub repository.